**Code review: a `~/.tmux.conf` for Claude Code**

A teammate who runs Claude Code inside tmux with Kitty as the outer terminal submitted this file, reporting that notifications now arrive but Shift+Enter still submits the prompt:

```bash
set -g allow-passthrough on
```

**Comment 1: the file solves one of two problems.** Inside tmux, Claude Code by default submits on Shift+Enter instead of inserting a newline, and its desktop notifications don't reach the outer terminal. The full configuration has four lines:

```bash
set -g allow-passthrough on
set -g focus-events on
set -s extended-keys on
set -as terminal-features 'xterm*:extkeys'
```

Apply it to the running server with `tmux source-file ~/.tmux.conf`.

**Comment 2: Shift+Enter depends on the last two lines.** Add `extended-keys` and the `terminal-features` entry. Reloading the file is only the first step: detach from tmux, attach again, and restart Claude Code.

**Comment 3: know the limits of `allow-passthrough`.** After a Claude Code restart, the line sends notifications to Ghostty, Kitty or iTerm2 from a visible pane. A pane in a window you aren't viewing stays silent with this configuration. Anyone on Claude Code before v2.1.326, or on tmux older than 3.3 (which lacks the option), should set Claude Code's `preferredNotifChannel` setting to `"iterm2"`, `"kitty"` or `"ghostty"`.

**Comment 4: `focus-events` matters for mods.** A Claude Code mod's `Image` needs both the `allow-passthrough` line and the `focus-events` line, together with the other requirements for drawing inside tmux. That change also calls for detaching, attaching again, and restarting Claude Code.

**Verdict:** changes requested; replace the file with the four-line version.